Thirty minutes was the per-attempt timeout chosen for a Go job that writes annual yearbooks for a rowing association, yet its non-streaming attempts to the Claude API still give up at 10 minutes.

A second limit is at work. On every request to the Claude API, the Anthropic Go SDK's default HTTP client waits no more than 10 minutes per attempt for response headers, whatever request timeout is set. A longer wait needs the timeout plus a client of the developer's own:

```go
client := anthropic.NewClient(
	option.WithRequestTimeout(30*time.Minute),
	option.WithHTTPClient(&http.Client{}),
)
```

Even with both options, a network might drop a connection that sits idle. For requests this long, `client.Messages.NewStreaming()` is the recommended route.